**The /onboarding command at Money Forward**

`/onboarding` is the command that runs the automated onboarding system Money Forward built on Claude Code. It guides new members interactively and handles frontend, backend and end-to-end repository setup.

```
/onboarding
```

Anthropic's case study ties it to Cloud Accounting Plus, one of Money Forward's fastest-growing products, whose development team expanded from Tokyo and Kansai to include teams in India and Vietnam. Onboarding had previously meant hours of troubleshooting.